Fatima, who maintains a charity's website, relies on a scheduled task in Claude Code on the web for a weekly link check. She has two worries: a run might never start without her noticing, and tidying up old cloud sessions might stop the task.

The Claude Code 2.1.323 release (November 12, 2026) added a message for each case. A failure notification arrives when a scheduled task's run can't start because its settings require a sandbox that isn't available where it runs. A cloud session's Delete dialog shows a warning when deleting the session will pause scheduled tasks that run in it.

If that notification arrives, Fatima looks at the sandbox requirement in the task's settings. When cleaning up, she reads each Delete dialog and keeps any session whose deletion would pause her link check.